The Denodo MCP Connector, which connects Claude Desktop to Denodo Virtual DataPort databases via MCP, provides five tools with fixed names and a further naming pattern built from a database name and a tagged view name:

```
get_database_schema
get_view_names
get_view_schema
run_vql_query
validate_vql_query
<database_name>_query_<tagged_view_name>
```

The last entry is a template rather than a literal tool name, with the two bracketed parts standing in for the database and the tagged view.